**I run Claude Code in auto mode on a repo full of uncommitted changes. Does anything stop it from wiping my local work with git?**

Yes. Claude Code 2.1.183 improved auto mode safety so that these destructive git commands are blocked when you didn't ask to discard local work:

```bash
git reset --hard
git checkout -- .
git clean -fd
git stash drop
```

The block is tied to your request, so it covers the case where you never asked for local changes to be thrown away. A separate rule in 2.1.183 handles `git commit --amend`: auto mode blocks it when the commit being amended wasn't made by the agent during the current session.